When Claude Code admits none of the MCP servers that developers add themselves, while the servers the organization delivers through `managedMcpServers` keep loading, a possible cause is a broken value in the organization's managed settings. Claude Code turns a wholly invalid `allowedMcpServers` into an empty allowlist and holds it there until an administrator corrects it. Servers in `managed-mcp.json` follow their own rules for skipping the allowlist check. A single bad entry has a smaller effect: that entry is removed and the remaining valid entries are enforced.